**Q: If someone's details are in Common Room's enrichment database, can they get them removed? I'm curious how that works, especially for people in California.**

Yes. The README for the Common Room plugin for Claude says that individuals whose data appears in Common Room's enrichment database have the right to request deletion from it under applicable privacy laws. To opt out of the sale of their data, they can submit a request through the Zoom Common Room data subject rights request form at https://zoom.us/dsar-form.

In California there is an additional route. Individuals there can use the state's Delete Request and Opt-Out Platform, known as DROP (https://privacy.ca.gov/drop/), to submit a single deletion request. That one request covers all registered companies, and Common Room is among them.